A newsletter-writing assistant promotes a working draft to its final name once the editor approves it. The developer's first handler simply moved the file, which wiped out last week's final copy stored under the same name.

With the memory tool on the Claude API, where the application runs the file operations that Claude requests, this job belongs to the `rename` command. It renames or moves a file or a directory, using `old_path` and `new_path`:

```json
{
  "command": "rename",
  "old_path": "/memories/draft.txt",
  "new_path": "/memories/final.txt"
}
```

Success returns `"Successfully renamed {old_path} to {new_path}"`. The handler must not overwrite an existing destination. If something already exists at `new_path`, it leaves that item alone and returns `"Error: The destination {new_path} already exists"`. In the newsletter case, the reply would be `Error: The destination /memories/final.txt already exists`.